**Design note: data handling and platform coverage for Claude prompt caching**

Prompt caching allows the API to pick up from a prefix that it has already processed, which lowers latency and spending when requests repeat the same opening content. Because something has to persist between requests for this to work, this note records what is kept, for how long, and where the feature runs.

*What is held.* Prompt caching is eligible for zero data retention (ZDR), and restrictions apply to Covered Models. Neither your prompts nor Claude's outputs are stored. The system holds KV cache representations and cryptographic hashes in memory for the cache TTL, meaning the lifetime of the entry, and deletes them promptly after expiry.

*How long that is.* The TTL is 5 minutes by default, with a 1-hour option that costs more. Using the cached content refreshes the entry at no extra charge. The lifetime counts from the beginning of the request that writes or reads the entry, so the minutes spent generating a response are already part of it. A 4-minute stream under the 5-minute TTL leaves a follow-up about 1 minute to start.

*When it is active.* Messages API requests are cached only if they include `cache_control`. Managed Agents always cache, default to the 5-minute lifetime, and list cache reads and writes in the session's usage.

*Where it is available.* Support is stable, not beta, on the Claude API, Microsoft Foundry, Claude Platform on AWS, Amazon Bedrock including bedrock-runtime, and both variants of Claude Models on Google Cloud (Anthropic managed and Google managed).